**How do I declare fields and describe them in an `Anthropic::BaseModel`?**

I've subclassed `Anthropic::BaseModel` in the Anthropic Ruby SDK, and now I'm staring at an empty class. How do I say which fields are mandatory, and where does the explanation of each field go?

**Answer:** Each field is one line. Write `required :name, Type` for a mandatory field and `optional :name, Type` for one that can be left out. The description goes in the `doc:` keyword on the same line.

```ruby
class GetWeatherInput < Anthropic::BaseModel
  required :location, String, doc: "The city and state, e.g. San Francisco, CA"
  optional :unit, Anthropic::EnumOf[:celsius, :fahrenheit], doc: "Temperature unit"
end
```

The field name is a symbol, the type comes second, and `doc:` follows. Both `required` and `optional` accept `doc:`, and a line without it, such as `required :code, String`, is also valid.